Extended is a second event that Anthropic added to Code with Claude, its series of developer events. The reason Anthropic gave was that demand exceeded the available space. In the company's words, "Demand for Code with Claude outpaced the room — so we extended." The added event was scheduled in the same three cities: San Francisco, London and Tokyo.